The `'name'` key of the `definition` array is where a PHP tool gets its name in the Claude API's tool runner, the beta SDK helper that executes tools for Claude. The Java SDK has the developer write no such entry: it snake-cases the name of the tool's input class. Both fragments below therefore yield a tool called `calculate_sum`, one by explicit string and the other by derivation from `CalculateSum`.

```php
definition: [
    'name' => 'calculate_sum',
    // description and input_schema follow
],
```

```java
@JsonClassDescription("Add two numbers together")
static class CalculateSum {
    @JsonPropertyDescription("First number")
    public double a;

    @JsonPropertyDescription("Second number")
    public double b;
}
```